About 34 public sources are downloaded on a first run or for a new quarter so that detectors have rules to cite. Keyed data lands in `data-cache/reference/<quarter>/reference.duckdb`, while policy PDFs (the NCCI manual, MLN articles) are stored as greppable text in `reference/<q>/policy/*.txt`. An existing file means no fetch is needed, and `REFERENCE-DATA.md` covers URLs and recovery for failed fetches or missing tables. Two node scripts in Anthropic's `fraud-detection` skill (anthropics/healthcare) do this work:

```bash
node "${CLAUDE_PLUGIN_ROOT}/skills/fraud-detection/scripts/fetch-reference.js" 2026q3
node "${CLAUDE_PLUGIN_ROOT}/skills/fraud-detection/scripts/fetch-enrichment.js"
```